On Monday, Tomás merged a file that requires two sign-offs on changes to his team's payments service. By Wednesday he noticed that Claude's automatic reviews no longer showed up on new pull requests there.

The policy file explains it. Tomás had turned on Claude Approvals, the GitHub pull request check that follows `.claude/approvals.yml` and reports who still has to approve (public beta, Team and Enterprise plans, on github.com including GitHub Enterprise Cloud). Code Review, another Claude Ship agent, normally stops its automatic reviews on a pull request when each changed file is under a directory with a policy file. The exception is when a rule for those files names the `claude/code_review` classifier.

Tomás's rules never named it. He can bring the reviews back by listing `claude/code_review` in a rule that matches the payments files, for example with `advisory: [claude/code_review]`.